`BUILD_PLAN.md` is described by the README of Anthropic's archived Long-Horizon Coding Agent Demo as "the most important file", since it tells the agent exactly what to build. The README asks it to include six parts: a project overview (what the app does and who it is for), the technology stack (framework, build tools, styling, backend), an API specification (endpoints, request/response schemas), data models (entities, relationships, database design), a UI specification (pages, components, layout) and test requirements (what tests to write and how to run them). A complete example is `prompts/canopy/BUILD_PLAN.md`.